**Only application code gets edited for `anthropic` 1.x, correct?**

*I planned to fix the SDK calls in `src/` and skip tests and the README. There is also a vendored library that uses old `anthropic` names, and I figured I'd patch that.*

Both parts of that plan need reversing. An `anthropic` Python SDK upgrade from 0.x to 1.x edits SDK call sites and also the tests, docs and README snippets, and notebooks that fall inside the scope you are upgrading. Tests have an extra condition: they must stay meaningful after the edit, so they should still check something real.

The vendored library is off limits. Vendored third-party code and installed packages are never touched, and the searches for old patterns exclude vendored code and virtualenvs from the start.